A web studio's project lead tracks client builds on boards in GoHighLevel. A homepage design is finished, and she wants to shift its card to review, hand it to a developer and leave a note.

The project-boards skill in the Task Manager for GoHighLevel plugin for Claude works with GoHighLevel Project Management. It lets her see spaces, lists and columns, add project tasks, move them to another column or list, assign them and comment on them, after approval. That covers all three of her steps: the move, the assignment and the comment. The plugin's marketplace listing notes that project boards are available when Project Management is on in the user's GoHighLevel location.